**What is "Skill 6" in Anthropic's Bio-Research plugin, and where does it live?**

Skill 6 is "Adversity Response Planning", subtitled "The Adversity Feature". It is a reference file belonging to the scientific-problem-selection skill in the Bio-Research plugin, which Anthropic publishes in its knowledge-work-plugins repository on GitHub. The file's path is `bio-research/skills/scientific-problem-selection/references/06-adversity-planning.md`. Its job is to help researchers get ready for the crises that it considers inevitable in a project, and to reframe those crises as opportunities.